**Q: Could someone sketch the whole life cycle of a Claude Message Batch in Rust? I'd like the big picture before I write any code.**

The Anthropic Rust SDK handles the Message Batches API in four steps. All the calls go through one handle taken from your `client`:

```rust
let batches = client.messages().batches();
let mut batch = batches.create(requests).await?;      // submit
batch = batches.retrieve(&batch.id).await?;           // repeat until ended
let mut results = batches.results(&batch.id).await?;  // read
```

Step one comes before this snippet: `requests` is a set of `BatchCreateRequest` values that you build, one per prompt. Step two submits them with `create`. Step three calls `retrieve` again and again, with a pause between calls, until `processing_status` equals `MessageBatchProcessingStatus::Ended`. Step four reads the outputs from `results`. Plan for a long step three, because a batch can take up to 24 hours.